"What work do I need to approve that Eve has already done for me?" is the question that attorneys ask on a platform whose maker, in its CEO's words, "went all-in on AI from the start." Software built earlier for plaintiff law firms typically focused on tracking labor and left the labor itself to people, according to Anthropic's case study. Taking on that heavy manual work was the stated reason for founding the company, Eve Legal, and the executive quoted is its CEO and Co-Founder, Jay Madheswaran.